# Worked example: finding earlier work in Claude Desktop on 3P

Dana uses Claude Desktop 20.24353.0 on third-party (3P) with Unified Claude, where conversations that start from the home screen are usually tasks. She starts a task outside any project and asks, "Where did we write the CSV cleanup script?"

**Step 1: the search.** Since the task is outside a project, Claude's search covers only chats and tasks that are in no project. Had the script been written in a project, Dana would need to ask from that project, where the search covers only that project's sessions.

**Step 2: reading the match.** Claude reads what Dana and Claude wrote, the names of attached files, text she pasted, and the names of the tools used with their file paths. On version 20.24353.0 or later, Claude also receives the tools' input, which includes the commands and the text of the script it wrote. The app masks some passwords and keys in that input, but not all. The tools' results are not provided.

**Step 3: a link.** Dana asks for a link to the match, which is possible in version 20.10192.0 or later. Clicking it opens that session in Claude Desktop.

**Step 4: a scheduled run.** Next she asks about a run of a scheduled task. The search finds no scheduled runs, project chats, or their threads, and Claude can't search from those sessions. The list of tasks, available only in a task, does find scheduled runs and tasks. It ignores project boundaries, and it misses chats and archived sessions.